Mei's infrastructure team runs an internal web service that prepares separate working copies of their large repository. To use it from Claude Code, she kept a local wrapper script whose only job was to call the service and pass along the resulting folder location.

The `WorktreeCreate` hook can talk to the service directly. A worktree is a separate working directory for a repository, and this hook supplies the path of a newly created one. Claude Code 2.1.84 (March 26, 2026) added `WorktreeCreate` support for `type: "http"`. Mei sets her hook's type to `"http"`, and her service returns the created worktree path via `hookSpecificOutput.worktreePath` in the response JSON:

```json
{
  "hookSpecificOutput": {
    "worktreePath": "/home/mei/worktrees/feature-search"
  }
}
```

The path shown is only an example. Developers need version 2.1.84 or later for the HTTP type.